At a software company, the head of revenue operations keeps customer records in Salesforce, usage data in Snowflake and billing in NetSuite. He wants Claude to work with current figures from all three, and he would prefer not to run a separate connection server for each system.

CData Connect AI addresses this case. According to its Claude marketplace listing, it connects Claude to more than 350 enterprise data sources, and Salesforce, Snowflake and NetSuite are the three examples it names. The listing says Claude can read, write, and act on those sources in real time. All of this runs through one remote MCP server, the link between Claude and the data, which the listing describes as fully hosted. For him, that means a single hosted server in place of three connections.